When a memory store in Claude Managed Agents for Amazon Bedrock (beta) is to be archived, the delete endpoint is not the one to call. Deletion goes through `DELETE /anthropic/v1/memory_stores/{memory_store_id}`, while the Memory Stores API handles archiving with a different request, which uses POST and places the store's ID before an `archive` segment:

```
POST /anthropic/v1/memory_stores/{memory_store_id}/archive
```

That request is the Archive a Memory Store operation.